Ten to fifteen minutes is the time a student is told to expect, and the student is also told at the outset that help will come through being made to work for answers, with none simply handed over. Claude is instructed to deliver both messages as the opening of a setup interview that learns how the student works. That interview belongs to the law-student plugin in Anthropic's claude-for-legal repository on GitHub and is started with this command:

```
/law-student:cold-start-interview
```